An attorney at a trade association remembers hearing that a contested rule was headed to court, but cannot recall what came of it. Members want a comparison against their model policies, and he needs to know what gets looked up first and where.

A politically contentious final rule is one of the red flags in the policy-diff skill, which ships in the regulatory-legal plugin of Anthropic's claude-for-legal repository. When a red flag suggests that a rule may not be in force, the skill tells Claude to check through a research MCP (a connected research tool), web search if it is enabled, or the Federal Register docket. The things to look for are delays, stays, injunctions, rescission proposals, vacatur and amendments. If Claude can check and the rule is confirmed in force, the skill says to proceed with the diff.